**What do I have to build to run Claude computer use myself?**

New to this. I want to handle the calls to `computer_toolset_20260801` on the Claude API in my own code. What are the pieces?

**Answer:** There are four steps:

1. Set up a computing environment, meaning a virtual or existing display for Claude to interact with.
2. Implement action handlers, which are functions for each action type Claude might request, such as `screenshot` or `left_click`.
3. Process Claude's tool calls by extracting them from each response and running them.
4. Implement the agent loop, which sends the results back and repeats until Claude returns no calls to the toolset's member tools.

If you would rather start from existing code, the Python and TypeScript SDKs have a computer toolset class for this version, currently in beta.